# Choosing how to distribute a Claude plugin you made

A Claude plugin can hold skills, commands, agents, hooks or connectors. Once you have created or uploaded one, the right way to hand it out depends on who should receive it. The first two routes below stay inside your organization and need a Team or Enterprise plan.

| Who needs the plugin | Route | What happens |
|---|---|---|
| A few colleagues you can name | **Share** | They get it directly from you. No Owner is involved, and nothing is published or reviewed. |
| Everyone in your organization | **Publish to org** | It goes to the organization's library, and an Owner decides who can find and install it. |
| A person in another organization or on a personal plan | The plugin file | You send the `.plugin` file or a zip of the plugin. They add it with **Add > Upload plugin**. |
| An audience wider than your organization | A marketplace or the directory | You put the plugin in a Git repository as a folder, then offer it through your own marketplace or the directory. |

Two limits of **Share** settle most cases. It reaches only members of the organization you belong to, which rules it out for a contact at another company. It also has no option for the whole organization, so company-wide reach means publishing to the library.

Keep one consequence of the file route in mind: the uploaded copy becomes a separate plugin on the recipient's account.

When a person asks for the quickest way to get a plugin to three teammates on a Team plan, the answer is **Share**, because it's something the author does alone. When the same person wants all staff to be able to find it, the answer is **Publish to org**.